On a Monday morning, a cloud engineer at a Vanta customer sees that one of the platform's automated security checks has failed. She wonders what the system does between that failure and the fix it shows her.

Vanta's remediation system uses Claude at that point, according to Vanta's Claude case study. When a compliance test fails, Claude analyzes the compliance issue and determines the customer's cloud environment. It then produces a fix tailored to that customer. The output can be step-by-step instructions, code snippets, solution templates, or commands for the AWS CLI, the command-line interface for AWS. The customer can apply it immediately. Vanta built the system this way because thousands of controls across multiple cloud providers made hand-written instructions impractical for its team to maintain at scale.